**How has Rogo's focus changed since it started, and where did Felix come from?**

Strib Walker, Rogo's Head of Product, told Anthropic that the early work was about proving frontier models could do serious finance work at all. As the underlying models matured, he said, Rogo's focus "moved up the stack" to three things: orchestrating multiple models, building deeper firm-specific intelligence, and turning point capabilities into end-to-end agentic workflows. By his account, that trajectory led to Felix, Rogo's agent orchestrator for end-to-end financial workflows, and also to the deeper integration of Claude into the Rogo platform.